**Deciding at run time whether to use async tools**

An application that switches among several Claude models cannot assume that each one accepts a deferred tool result, because support for async tools on the Messages API varies by model and platform. Code on the Claude API gained a way to ask when the feature launched on December 9, 2026. If your SDK lacks the types, upgrade to its latest version. Then look the model up in the Models API and read this value:

```
capabilities.async_tools.supported
```